# Code review: an SSH setup for Claude Desktop on Linux laptops

A team submitted three files for devices that open Claude Desktop SSH remote sessions.

**1. The wrapper that `sshClientPath` names**

```sh
#!/bin/sh
exec /usr/bin/ssh "$@" 2>/dev/null
```

Remove `2>/dev/null`. With standard error redirected, the sign-in helper that shows OpenSSH prompts fails, and the card "Claude's SSH sign-in helper isn't working on this computer" reports `it cannot reach Claude because ssh's stderr is redirected, for example by a wrapper script`. The same requirement applies to the first `ssh` on the user's `PATH`. Also confirm that the wrapper is deployed and runnable: a program that is missing, can't be run or is too old produces "Ask your IT team to fix the configured SSH program", with the path under **View details**. On Windows, the program must also meet the conditions for a Git for Windows client or a per-user client.

**2. The user's `~/.ssh/config`**

```text
Host build01
    ProxyJump CORP\alice@bastion
```

On macOS or Linux, this can raise "This computer's ssh refuses the jump host's user name", with details ending in `the name is the jump host's`. Move the name to the jump host's own block:

```text
Host build01
    ProxyJump bastion

Host bastion
    User CORP\alice
```

**3. An SSH configuration file with a relative include**

```text
Include ssh_config.d/*.conf
```

If the card "This computer's ssh refuses a backslash or dollar sign in user names" ends with `needs the Include line in this file to use a full path` and names this file, the app couldn't pass a name like `DOMAIN\user` to OpenSSH. Write the path from `/`, for example `Include /etc/ssh/ssh_config.d/*.conf`. Two other endings, `couldn't find which system ssh_config this ssh reads` and `couldn't write that file`, call only for another try.